**Messages API returns 400 `cmek_key_disabled`. Meaning?**

The workspace that you are calling uses a customer-managed encryption key (CMEK), and that key is disabled. While it stays disabled, Claude Messages API requests in any workspace using the key return a 400 error with the code `cmek_key_disabled`.

The fix is to re-enable the key in your key management service (KMS). Requests that failed in the meantime aren't retried for you, so resend the ones you still need. Don't confuse this code with `cmek_key_unreachable`, which comes with a 503 status and means that Anthropic can't reach the key, for example during a KMS outage.